Thinking-off code on the Claude Messages API sets `thinking.type` to `"disabled"` or `"between_tools"` so that Claude answers with no reasoning first. That code only runs on models that permit it, and it fails on a model that always thinks, such as Claude Sonnet 5.6. Replace it before migrating to such a model. The replacement is low effort, which both kinds of model accept: those that always think and those that can have thinking turned off. For a move to Claude Sonnet 5.6 from thinking off, `low` effort is the starting point.